Memory stores attached to a running self-hosted Claude Managed Agents session (beta) do not sync on a fixed clock. After each call to a tool that executes in your sandbox, the SDK's `EnvironmentWorker` checks a minimum gap between syncs, 15 seconds unless changed. That gap is configured with `memory_sync_interval` in Python, `memorySyncIntervalMs` in TypeScript and `MemorySyncInterval` in Go. A separate question is whether a file the agent removes from its local copy also disappears from the store, and `memory_sync_deletions` (TypeScript: `memorySyncDeletions`; Go: `MemorySyncDeletions`) controls that.